`authentication_error` (HTTP 401) is what the Claude API returns when a request has no `x-api-key` or `Authorization` header, when the API key has an invalid format, or when the key has been revoked or deleted. One exception matters for SDK users. If no credential is configured at all, the Python and TypeScript SDKs for the Claude API fail before the request is sent, so no 401 exists to catch.